**Questions and answers on the Zoom plugin's Team Chat reference**

*What is the file for?* The Team Chat reference in the Zoom plugin for Claude is meant for endpoint discovery and inventory. It directs developers to `../examples/` for orchestration patterns and says that directory is not the canonical source of path names.

*How much does it cover?* It counts 107 endpoint operations, 69 path templates and 16 tags, a tag being a named group of operations.

*Which tags are biggest?* Chat Channels and Chat Channels (Account-level) have 16 operations each. Chat Messages has 15 and Shared Spaces has 13.

*What are the other twelve?* IM Groups has 8 operations. Chat Channel Mention Group and Chat Migration have 7 each, Legal Hold has 6, and Chat Files has 4. Chat Emoji, Chat Reminder and Contacts have 3 each. Chat Sessions and Reports have 2 each, and IM Chat and Invitations have 1 each.

*Why does "List channel activity logs" appear twice?* Two endpoints share that summary. `GET /chat/activities/channels` (`listAllChannelActivityLogs`) is under Chat Channels, and `GET /chat/channels/{channelId}/activities` (`listChannelActivityLogs`) is under the account-level tag.

*What does `PATCH /chat/channels/events` do?* It performs operations on channels, under the operation ID `PerformOperationsOnChannels`.

*Do all account-level paths include `{userId}`?* No. `GET /chat/channels` (`getAccountChannels`) lists the account's public channels, and `POST /chat/channels/search` (`searchChannels`) searches a user's or account's channels. GET (`getChannelRetention`) and PATCH (`updateChannelRetention`) on `/chat/channels/{channelId}/retention` read and update a channel's retention policy.